**What actually changes on my machine when a plugin auto-updates in a Claude Desktop 3P Code session? Just some files?**

More than files. In Claude Desktop on third-party (3P), after Claude Code updates a plugin, the hooks and MCP servers of the new version begin running no later than the start of your next Code session. If the new version depends on plugins that you don't have, Claude Code installs them as well.

Removal is possible too. A marketplace that stops listing a plugin can have Claude Code uninstall it, and that uninstall erases the plugin's saved options and its data folder.